Rosa runs a landscaping crew and has sent the same quote layout for years. Her cousin Teo just opened a pressure-washing business and has never sent a formal bid. Both want Claude to draft their next one, and Rosa wonders whether her layout will be thrown out.

Rosa keeps hers. The proposal-builder skill, part of Anthropic's Small Business plugin in the GitHub repository anthropics/knowledge-work-plugins, tells Claude to use the business owner's own proposal template when one exists.

Teo has nothing to start from, so the fallback applies. The skill's reference file proposal_structure.md describes a standard layout for that case. The file has a second job as well: its structure is what Claude offers to save as the template for an owner who has never had one, as with Teo.